**`/status`, ctrl+r and menu keys in Claude Code**

`/status` became the home of system and account status in Claude Code 0.2.105, released on May 8, 2025. Two interface shortcuts predated it, both from April 2, 2025. Version 0.2.54 added ctrl+r to see the full output of long tool results, and version 0.2.61 added menu navigation with vim-style keys (j/k) or bash/emacs shortcuts (Ctrl+n/p).